The managing partner of a small commercial firm is setting fixed fees for next year and needs a realistic sense of how much lawyer time AI software can take off a single agreement. One published figure comes from Spellbook, a legal AI company whose Claude-powered agents draft and review contracts inside Microsoft Word. According to Anthropic's customer case study, an agreement that took 10 hours of lawyer work now takes about one hour with Spellbook. Scott Stevenson, Spellbook's CEO and co-founder, calls this "a true 10x efficiency improvement."

The old 10 hours went to reading every line by hand, editing manually, and copying and pasting between agreements. Spellbook's agents now spot issues, negotiate terms and revise the agreement directly in the document. The case study also prices the old way: at a top firm where a partner bills $1,000 an hour, 10 hours made an agreement a $10,000 document.